# Decision guide: managing participants in Zoom Windows Meeting SDK breakout rooms

This guide matches common needs to the breakout room ("BO") calls and settings shown in the Zoom plugin's example in Anthropic's knowledge-work-plugins repository. Settings are fields of the `BOOption` struct, which the Creator role (`IBOCreator`) applies. Actions on running rooms belong to the Admin role (`IBOAdmin`).

**Should participants pick their own room?** Set `IsParticipantCanChooseBO` to true to allow self-selection. The struct's other participant permissions are `IsParticipantCanReturnToMainSessionAtAnyTime` and `IsAutoMoveAllAssignedParticipantsEnabled`.

**Is the event a webinar?** Three fields are meant for webinars: `IsPanelistCanChooseBO`, `IsAttendeeCanChooseBO` and `IsAttendeeContained`.

**Does a new user need a room after the rooms have started?** Call `AssignNewUserToRunningBO(userId, roomId)` as Admin. The Creator's `AssignUserToBO` serves a different moment, the period before rooms start.

**Does an assigned user need a different room?** `SwitchAssignedUserToRunningBO(userId, newRoomId)` moves that person while the rooms are running.

**Do all rooms need the same announcement?** `BroadcastMessage(message)` sends it to every room and returns a bool for success.

```cpp
void BroadcastMessage(IBOAdmin* admin, const wchar_t* message) {
    if (!admin) return;

    bool success = admin->BroadcastMessage(message);
    std::wcout << L"[BO] Broadcast: " << (success ? L"OK" : L"FAILED") << std::endl;
}
```

**Has someone asked for help?** The request arrives in `onHelpRequestReceived(strUserID)`, a callback that the application implements on the `IBOAdminEvent` listener. Two responses are available: `JoinBOByUserRequest(strUserID)` takes the admin into that user's room, and `IgnoreUserHelpRequest(strUserID)` dismisses the request. The example joins the room and leaves the ignore call commented out as the second option.